The README of the assistant-ui quickstart in Anthropic's claude-quickstarts repository describes an agent app as having two halves. assistant-ui covers the chat UI: it gives you primitives (composer, thread, tool cards, an approval gate) and asks you to bring the runtime. Claude Managed Agents covers the agent: it gives you the session, meaning a durable place to think, a sandbox to run code, and a loop that survives your tab closing, and asks you to bring the surface. In the README's words, "Each ships the half the other doesn't."